**If I use `@anthropic-ai/vertex-sdk` in TypeScript, what else must change when I adopt Claude API version 2026-10-21?** I haven't started yet and would like to avoid surprises.

Upgrade `@anthropic-ai/sdk` to 1.0.0, the first TypeScript SDK version that uses `2026-10-21`, and move `@anthropic-ai/vertex-sdk` to v1 in the same upgrade. The rule covers five packages:

- `@anthropic-ai/bedrock-sdk`
- `@anthropic-ai/vertex-sdk`
- `@anthropic-ai/foundry-sdk`
- `@anthropic-ai/aws-sdk`
- `@anthropic-ai/google-cloud-sdk`

Their v1 releases need v1 of `@anthropic-ai/sdk`, while their earlier versions need a version below 1. Leave one behind and your package manager installs a second, older copy of `@anthropic-ai/sdk` for it.